**Q: Server error, connection lost, computer went to sleep: what separates these three "mid-response" errors in Claude Code?**

Each one precedes the notice `The response above may be incomplete.` and names why the stream failed.

- `Server error mid-response` is an overloaded or 5xx server error in the middle of the stream. It requires v2.1.199 or later. Earlier versions discarded the partial output and reported the whole turn as an error.
- `Connection lost mid-response` means the connection dropped, or a proxy or gateway ended the response body cleanly before the response had finished.
- `Your computer went to sleep mid-response` means Claude Code detected that the machine slept during streaming. On wake, it treats the connection as broken and stops reading from it.